**What does a service account ID look like?**

*Got a pile of identifiers in a config file. Which one is the Claude API service account?*

Look for the value that begins with `svac_`. Service account IDs in the Claude API carry that prefix, as in `svac_01SDCCSbTxrXDpWc1phhtcfK`. A service account, which is a named non-human identity in your organization, also has a name such as `ci-deploy-bot`, but the lookup goes by ID. The `svac_...` value fills the `service_account_id` path parameter of the Get Service Account endpoint, `GET /v1/organizations/service_accounts/{service_account_id}`, and appears in the `id` field of the response. That call needs an OAuth access token with the `org:admin` scope, and Admin API keys are not accepted.